A line such as `outc_01a...: satisfied` pairs an outcome's ID with the grader's result in Claude Managed Agents (beta), where an outcome is a rubric-graded goal given to a session. Python code can print such lines without watching the event stream: it fetches the session by ID, then iterates over its evaluations.

```python
session = client.beta.sessions.retrieve(session.id)
for ev in session.outcome_evaluations:
    print(f"{ev.outcome_id}: {ev.result}")  # outc_01a...: satisfied
```

The call doing the polling is `client.beta.sessions.retrieve`, and the list being read is `outcome_evaluations`.